**Hi! I was going to catch the failure when a chat gets too long for Claude, then summarize inside my exception handler. Good pattern?**

That fires too late. On-demand compaction (Claude API beta, header `compact-2026-09-04`) works by sending the conversation as it stands with `"compaction": {"type": "summarize"}`, and those messages must still fit the model's context window. A history that has already outgrown the window can't be rescued this way.

Act earlier instead. After each turn, add `input_tokens` and `output_tokens` from the response's `usage` to estimate the next request; with prompt caching, also add `cache_read_input_tokens` and `cache_creation_input_tokens`. Compare the total with a threshold near your real input budget and below the context window, and send the compaction request once the total passes it.